**An internal tools engineer gets a different kind of ticket**

Until now, every Claude task at a ferry-booking company has been about prompts and responses. Then a ticket arrives asking for an internal back-office page concerned with how the company itself runs and oversees its use of Claude. The engineer searches through the features for sending messages and finds nothing that fits.

The search is in the wrong place. For administration and governance, Claude Platform has three separate interfaces:

- the Admin API
- the Usage and Cost Analytics API
- the Compliance API

Features such as batch processing, prompt caching or custom tools shape how requests to Claude are handled, while these three APIs are the ones meant for administering and governing an organization's use of the platform. The engineer should start the back-office page from them.